A greeting-card shop sends two kinds of request to Claude Opus 5.6. One writes verses and offers Claude no functions. The other can check print stock. The developer's cost sheet adds a flat 285 tokens to both and treats that as the whole overhead.

The 285 figure is the size of the special system prompt that the Claude API includes to enable tool use on Claude Opus 5.6 when `tool_choice` is `auto` or `none`. Like every per-model count, it assumes that at least one tool is provided. If no `tools` are provided, a tool choice of `none` uses 0 additional system prompt tokens, so verse requests sent that way need no such line.

For stock checks, 285 is only part of the overhead. The count excludes the `tools` parameter, `tool_use` blocks (Claude's calls), and `tool_result` blocks (the returned data), which the sheet must add separately.